**NumbersGame Ramp: Ramp spend beside the ledger**

NumbersGame Ramp, also written Numbers Game – Ramp, is a plugin listed on the Claude marketplace for accounting firms. Its tagline is "Read your clients' Ramp spend next to their books." A firm that uses it can look at each client's Ramp business in Claude, alongside the books that the same client keeps in QuickBooks Online or Xero.

The listing describes the plugin as read-only. It never creates, approves, pays or changes anything in Ramp. It also leaves synchronization where it was: Ramp's own accounting sync keeps doing the syncing. An accountant can learn through Claude that a bill is still waiting for approval, but the plugin will not approve or pay that bill.

The design assumes a practice with many clients. A single Numbers Game login covers every client business that the firm connects, and each company has one Ramp entity.

The listing also says how data is handled. Numbers Game states that it does not store Ramp records. It reads them at the moment the user asks and passes them to Claude. Three kinds of employee information are never passed on: email addresses, phone numbers and bank details.